**`create_new`, the default `output_behavior` of a dream**

`output_behavior` is an optional parameter of the Claude API's beta endpoint `POST /v1/dreams` that says where a dream (a job that reorganizes a memory store from past sessions) writes its result. Left out, it defaults to `create_new`. The result then goes to a new memory store, in the same workspace as the dream, that starts as a copy of the input memory store. The input store is not changed.

```json
"output_behavior": {"type": "create_new"}
```